**Claude in Chrome side panel: continuing a task in the Claude apps**

The Claude in Chrome side panel lets a user start a task in a browser tab and finish it later in another Claude app. Anthropic names three places where the task can be completed: the Claude desktop app, the Claude web app and the Claude mobile app. This came with the announcement that the side panel is now a Claude Cowork session.